After a spoken conversation with Claude, what remains is text: a transcript sits in your chat history next to your typed conversations. The sound of your voice is discarded once it has been converted, unless you decide otherwise. That decision is offered on four plans, namely Free, Pro, Max, and Ultra, where you may share the audio to help Anthropic make dictation and voice mode better. Deleting the audio is voice mode's default handling of voice recordings.